**/schedule in Claude Cowork**

`/schedule` makes a task recur in Claude Cowork. Type it in the prompt, or open **Scheduled** in the Cowork sidebar. This example runs the `/standup` skill to write an on-call handoff brief at each rotation change:

```
/schedule Every Monday at 9am, run /standup over the prior 7 days of pages, #support-escalations, and prod deploys, write the handoff to Platform/Oncall/<week>.md, and post it to #oncall
```

The brief then gets written at the end of every rotation, whether you remembered or not.